**31 browser tool-use variants in the Claude Messages API**

Thirty-one block types describe browser tool calls in the Claude Messages API, and examples include `BrowserNewTabToolUseBlock`, `BrowserListTabsToolUseBlock` and `BrowserNavigateToolUseBlock`. All 31 are gathered under the union `BrowserToolUseBlock`. That union is one of three alternatives in a wider type, next to `ComputerToolUseBlock` and the generic `ToolUseBlock`. The wider type covering all three is called `ToolsetToolUseBlock`.